**Four misconceptions about Claude user profiles on cloud platforms**

A user profile represents one end customer of your product, and its ID travels with that customer's requests to Claude. The beliefs below cause trouble once those requests go through a cloud platform.

**"Every platform validates the ID the same way."** They differ. Some platforms check the ID on each request and others don't, so the checking you get depends on where the request lands. On Microsoft Foundry deployments hosted on Anthropic, for instance, a request carrying the ID of a profile from your Claude API organization returns a `400` until the organization link exists. On Amazon Bedrock and Claude Models on Google Cloud (Google managed), by contrast, a request can succeed without confirming that its ID is one of yours.

**"A well-formed ID is always accepted."** Format is only one reason for rejection. If the customer's user profile has an open restriction or ban, Amazon Bedrock and Claude Models on Google Cloud (Google managed) can each refuse requests bearing that ID.

**"We can link as many accounts and projects as we like."** Linking ties an AWS account or Google Cloud project to the organization that creates your user profiles, and the Verification Portal limits how many you can link. A team that creates one project per region or per environment should raise the count with its Anthropic account team, which is the contact for linking more.

**"One account can be linked to two organizations."** The portal's other limit rules this out. Once an account or project is linked to one organization, the portal refuses it for any other. Since you can't unlink it yourself, choose the organization with care before the first link, and ask the account team if the link has to move later.